**30 and 100: how often Claude Code routines can be fired**

Clicking **Run now** in the Claude Code web UI uses up the same allowance as calling a routine over HTTP, and so does a one-shot re-arm: together they may total 30 fires per hour for one routine. The number 100 applies at the account level and caps API fires per hour summed over every routine. These are the rate limits of the routine fire endpoint, an experimental API whose limits might change. A routine is a saved prompt, repositories and connectors on Claude Code on the web.